**How do I know the Slack channel can really see the oncall-kit repo?**

Ask from the channel itself. Phase 4 (Install) of the `oncall-setup` skill in Anthropic's oncall-kit uses this message as the proof:

```
@Claude what can you access from this channel?
```

Then have Claude read `ONCALL.md`, the team's policy file, back to you. If it can't read the repo, setup stops there, because pasting routines against a repo that the channel can't reach fails silently. Once the check passes, the gap recorded as "channel connectivity: unverified" is cleared from `STACK.md`, the file that maps capabilities to the tools your channel has connected.